`skills/edgartools/SKILL.md` is a custom Skill included in The Research Desk workshop for Claude Managed Agents. It teaches the agents the API of `edgartools`, which they use to read SEC filings. At provision time the Skill is uploaded via the Skills API and attached to the analyst agents. The agents' environment is a cloud container that has `edgartools` preinstalled, with networking limited to SEC and package hosts.